**Which parameter controls TLS to the database?**

*New to this. Our self-hosted Claude Managed Agents connection string has an `ssl` parameter that someone copied from another app, and I've been asked to prepare the upgrade.*

Use `sslmode`. In self-hosted Claude Managed Agents database connection strings, TLS is configured with the `sslmode` parameter instead of `ssl`, so replace the copied parameter.

This is a startup requirement: it's one of the connection string rules that must be met before the upgraded server will start, and it applies no matter which release you're leaving. If your database settings hold more than one connection string, go through each of them, and make the edits in the new release's files.